**Q: Is it true that `kubectl delete pod` isn't the clean way to end a session in the Agent SDK hosting cookbook's Kubernetes tier?**

That's right. In the Kubernetes tier of the Claude Agent SDK hosting cookbook (anthropics/claude-cookbooks), `kubectl delete pod` does work, but it leaves a stale session-to-pod-IP entry in Redis, where the gateway keeps its routing map. The entry stays until the next request on that session returns 502. End the session through the gateway with `DELETE /sessions/{session_id}` so that the mapping is cleaned up:

```bash
curl -X DELETE http://localhost:8080/sessions/demo \
  -H "Authorization: Bearer $ALICE_TOKEN"
```

Like every other session operation, deletion is owner-only. In this example, `$ALICE_TOKEN` is the bearer token of the demo tenant `alice`, who created the session `demo`.